**Q: I'm running a very large number of concurrent async Claude requests from Python. Can I swap the SDK's HTTP layer for something suited to that load?**

Yes. For high-concurrency async workloads, the Anthropic Python SDK offers an aiohttp backend in place of its default httpx2 backend. First install the package with the aiohttp extra:

```bash
pip install "anthropic[aiohttp]"
```

Then pass a `DefaultAioHttpClient` instance as the `http_client` argument of `AsyncAnthropic`, the SDK's async client for the Claude API:

```python
from anthropic import AsyncAnthropic, DefaultAioHttpClient

async with AsyncAnthropic(http_client=DefaultAioHttpClient()) as client:
    ...
```

Your requests go inside the `async with` block, in place of the `...`.